**Taking a credential vault out of use in a Java Managed Agents app**

A Java service may create one vault per user to hold MCP server credentials for Claude Managed Agents, and later need to retire one of them. All the service has to supply is that vault's ID, the `vlt_` value it received at creation. The operation is archiving, and it lives in the beta part of the Anthropic Java SDK as the `archive` method on `client.beta().vaults()`.

```java
var vault = client.beta().vaults().create(VaultCreateParams.builder()
    .displayName("Alice")
    .build());

// later
client.beta().vaults().archive(vault.id());
```